**Tools I don't implement get disabled automatically, I thought. So why is the model being offered all of them since I added an `execute` override?**

The automatic disabling no longer applies once you override `execute`. Ordinarily, in the Anthropic TypeScript SDK's beta computer toolset (`computer_toolset_20260801`), a tool you don't override in your `BetaAbstractComputerToolset20260801` subclass is sent to the API as `enabled: false`. Overriding `execute(ctx, name, input)`, the hook that wraps or forwards every call, marks every tool as served, so the model is offered all of them.

The fix is to turn off the tools you don't serve in the `configs` option:

```ts
const desktop = new MyDesktop(backend, {
  confirm,
  configs: { zoom: { enabled: false } },
});
```

`MyDesktop` is your subclass, `backend` reaches the desktop, and `confirm` is your approval callback. Add one entry for each tool you don't serve.